The engineer who connected a city library's room-booking system to Claude has left, and the certificate signer's expiry date is approaching. Her successor opens the Helm values and finds `serverCertSecret` set.

That value means the team supplied a server certificate to its Claude Enterprise MCP tunnel. The matching procedure is "Replace the CA of your server certificate," where CA stands for certificate authority. Every `kubectl apply` or Kustomize install follows this procedure too, using the Helm steps.

Preparation comes before the steps. You need a terminal with OpenSSL 3, access to each install, an Owner (Owner or Primary Owner), and room for one more CA under the tunnel's limit of two. Any `helm upgrade` also needs the chart version and digest. The first step is then to record the old CA's fingerprint, which later identifies the CA that the Owner revokes.